A failed check, a large discrepancy, missing data or a failed sync in a TRES Finance XLSX export is reported under red flags, the first group in the summary when any exist. Headline figures such as total value, count and gains/losses go in the next group, key metrics. These two definitions are written into the findings format that the `tres-report-analyzer` skill of the TRES Finance plugin for Claude Code gives to Claude.